**Q: I review units for a living and want Oak's principles tied to Oak's real curriculum data. Which part of the Oak National Academy plugin for Claude does that?**

Use `oak-curriculum-principles-mcp-enabled`. According to the plugin's Claude marketplace listing, it grounds Oak National Academy's six curriculum principles in Oak's live curriculum data, and it does so by using the Oak Curriculum MCP server (MCP stands for Model Context Protocol). The six principles are knowledge and vocabulary rich, sequenced and coherent, evidence-informed, flexible, diverse, and accessible. The component is meant for creating or reviewing a curriculum, unit, lesson or resource, so reviewing units is one of its stated uses.